**Moving Claude API code to API version 2026-10-21**

A developer whose code calls the Claude API and who wants it on API version `2026-10-21` can have Claude Code do the migration. Release 2.1.307 of Claude Code, dated October 21, 2026, introduced a command for this job under the `/claude-api` skill. The subcommand is named `api-version`, so the full command to type is:

```
/claude-api api-version
```